**Briefing: the Screen Browser plugin**

Screen Browser is a plugin listed in the Claude marketplace on claude.com, at https://claude.com/marketplace/plugins/screen-browser. Its purpose, as the listing states it, is to record demo, tutorial and promo videos of a web app. The videos come with AI voiceover, meaning spoken narration produced by AI.

*How a video gets made.* The listing divides the work among three parties. The user supplies the starting material in one of two ways: by giving their AI the address of the app, or by letting the AI read their code. Writing the script falls to the AI. Screen Browser then records the video and hands it back.

*What the plugin contains.* Two components appear under the listing's "What’s included" heading, and their names differ only in capitalization. The first, Screenbrowser with a capital S, is a connector, and the address it connects to is mcp.screenbrowser.com. The second, written entirely in lowercase as screenbrowser, is the component for recording a video of a web app with Screen Browser.

*Spelling.* Three forms of the name are in use. The plugin is Screen Browser, in two words. The connector is Screenbrowser, and the recording component is screenbrowser.

*Adding it.* The marketplace page carries an "Add to Claude" link, which opens in a new tab.